**Practice problems: async tools in Claude Managed Agents**

Background: async tools, enabled through the `async_tools` field, let a Managed Agents agent keep going while its tool calls run.

**Problem 1.** Four teams want the feature. Team A runs on Amazon Bedrock. Team B has a client already in production. Team C operates a self-hosted Claude Managed Agents server. Team D is writing a new client for new deployments on a supported model. Who should enable it?

*Answer.* Team D. Bedrock and self-hosted servers are both places to leave it off, and Team B should hold back because async tools alter how a client must answer calls.

**Problem 2.** Team C's C# code crashes when it reads `async_tools` from a session. Why?

*Answer.* Self-hosted servers leave that field out of session responses, and reading it there throws in the C#, Java and PHP SDKs. A self-hosted sandbox is a different thing from such a server.

**Problem 3.** Team D's scheduled deployment has async tools on, and the team replaces its agent. Are models checked again?

*Answer.* Yes. The support check runs when the field is turned on and again when the agent changes while it is on.

**Problem 4.** A session create returns 400 with `error.details.error_code` set to `async_tools_unsupported`. Is a model certainly at fault?

*Answer.* No. An unsupported model is one cause, but the feature may also not be offered to the caller or for the session's configuration. Creating the session again without the field gets past it.

**Problem 5.** A developer used to the Messages API's async tools plans to send a "still running" notice, then the result. Does that carry over?

*Answer.* It doesn't, as these are distinct features. In Managed Agents the server informs the model, and a call takes one result at most.